# Which products feed the remote session endpoints

The Compliance API's remote family, at `/v1/compliance/apps/sessions/remote`, gives Claude Enterprise organizations read-only access to transcripts of sessions that run in the cloud in Anthropic-managed environments. Its list accepts a user filter, using IDs taken from the List organization users endpoint. Four products supply its sessions and no others do: Cowork, Claude Tag, Claude Duet, and the new projects experience.

Location is therefore only part of the rule. Three cases show this, each identified by its `product_surface` value in responses.

**Cowork follows location.** A Cowork session in an Anthropic-managed cloud environment is `cowork_remote`, which includes sessions begun on claude.ai web or mobile and cloud runs of Cowork scheduled tasks. When Cowork runs in Claude Desktop on the user's machine, the session belongs to the local family as `cowork`. Both have stable coverage.

**Claude Tag extends beyond Anthropic's environments.** Sessions started in Slack are returned as `claude_tag` whether they run in an Anthropic-managed environment or on a self-hosted runner pool. Coverage is in beta.

**Projects ignore location.** In the new projects experience, a project's conversation and its threads are returned as `claude_projects` wherever they run. Coverage is in beta here too.

One exclusion runs the other way. Claude Code cloud sessions, including Claude Code cloud scheduled tasks, run on cloud infrastructure, yet they are not remote sessions and the session endpoints do not return them. The exception is a cloud session that belongs to a project in the new projects experience.

A scheduled task makes the contrast concrete: its cloud run is returned when it is a Cowork task, and omitted when it is a Claude Code task outside such a project.